Factory, the company that builds autonomous software engineering systems called Droids, chose Anthropic's Claude 3 model family as the AI behind them. Anthropic's case study on Factory explains the requirement that drove the choice: to create these autonomous systems, the company needed models capable of complex reasoning, planning and decision-making, and it found them in the Claude 3 models.